**Someone on my team reckons the AWS offerings only carry finished features, so the Claude Managed Agents toolset must be out of beta there. True?**

That's a mistaken assumption. The agent toolset, meaning the built-in tools that Claude can use autonomously within a Managed Agents session, is in beta on each platform that offers it: the Claude API, Claude Platform on AWS and Amazon Bedrock. Changing models doesn't help either, because the toolset is in beta on every model, whether you pick `claude-sonnet-4-6`, `claude-haiku-5-5` or `claude-fable-5-2`. The required beta header is `managed-agents-2026-04-01`.

One platform difference does exist, though it concerns tools and not status: on Amazon Bedrock, the web fetch and web search tools are not available.